A frontend lead has two tickets: one routine, and one feature that has stalled twice because nobody is sure how to build it. She wants a rule for which model to hand each to. Vladislav Tankov, CTO at JetBrains, gave his team's rule in an Anthropic interview from August 2026. Opus is seen as a workhorse, he said, and you can be very sure it will do the work. Claude Fable 5 is where you go when you really need good reasoning, almost need a partner, and are unsure yourself how to do the thing. His example: a JetBrains tech lead took on a rich text editor component the company had attempted a few times over the years, and Claude Fable 5 "almost one-shotted it."